A front-end developer shares a repository with the database team, whose `seed-db` skill clutters her slash menu in Claude Code. She considered editing the skill's file, but it belongs to the other team and the change would show up in her commits.

The `skillOverrides` setting hides or collapses a skill without editing its `SKILL.md`. It is an object that maps skill names to values, and Claude Code applies each value to the skill list Claude sees and to `/` autocomplete. The key can go in any settings file, such as `.claude/settings.local.json`:

```json
{
  "skillOverrides": {
    "seed-db": "off"
  }
}
```

The value `"off"` hides the skill from Claude and from autocomplete. By default the key is unset and every skill is `"on"`. Overrides don't apply to skills from plugins installed from a marketplace, which are managed through `/plugin`.